A site reliability engineer at a shipping company wants a quick look at one MCP server's record from her terminal, with no script or SDK to set up. Her company uses Claude Enterprise.

One curl command against the Claude API's Get Connector endpoint does it:

```bash
curl https://api.anthropic.com/v1/organizations/connectors/$CONNECTOR_ID \
    -H 'anthropic-version: 2026-10-21' \
    -H 'anthropic-beta: ce-connectors-2026-09-16' \
    -H "Authorization: Bearer $ANTHROPIC_API_KEY"
```

`$CONNECTOR_ID` holds the Connector's ID, prefixed `mcpsrv_`. `$ANTHROPIC_API_KEY` holds an Admin API key with the `read:connectors` or `read:org_audit` scope, or a Compliance Access Key with `read:compliance_org_data`, which is accepted only while the Compliance API is enabled. Leaving out the `anthropic-beta` line returns `404`.

The Connectors API is in beta for Claude Enterprise organizations only. Claude Platform (Claude Console) organizations and organizations with HIPAA readiness enabled cannot use it.